**Harmonic's data in Claude**

Harmonic, as listed in the Claude marketplace, lets users search, enrich and research startups and companies. These three activities draw on Harmonic's proprietary data. According to the listing, that data covers millions of companies as well as the people behind them. The figure of "millions" is the listing's own claim, and it gives no more exact count.